**HTTP 409 from a conditional memory delete on Amazon Bedrock**

A 409 status with the memory still in place is the result of a conditional delete whose hashes disagree. On the beta Delete a Memory endpoint of the Claude API on Amazon Bedrock, a caller can supply the hash it expects the memory to have. The delete depends on that value being equal to the memory's current `content_sha256`, and when the two are different the call fails and removes nothing. The expected hash travels in the optional query parameter `expected_content_sha256`.